`drawWebView` is available in both modes of the Zoom Apps Layers API: immersive mode, which controls the entire meeting view, and camera mode, which affects only the user's camera feed. The Zoom plugin's camera mode example lists it as "Yes" for each. In camera mode the webview renders the app's home URL off-screen, and the example draws it across the whole virtual camera frame, whose width and height are held in `rtWidth` and `rtHeight`:

```javascript
await zoomSdk.drawWebView({
  x: 0, y: 0,
  width: rtWidth, height: rtHeight,
  zIndex: 2
});
```